**Troubleshooting Claude Desktop with Claude for Government: what to try and whom to ask**

**Sign-in worked, but no models are listed.**
The model picker offers only the models your organization gives you. When it is empty even though you signed in, ask your organization's owner to check your access.

**A colleague has a feature that you don't.**
This can be normal. Your organization's settings and your computer together decide which features you get, including web search, working in folders, and Code (for software development). Two people may therefore see different things. If something is missing for you, raise it with your organization's owner.

**Your home screen asks you to choose Chat or Cowork.**
That layout belongs to versions before version 4. To confirm, open **About** from the app's menu and look at the number before the first dot. Selecting **Check for Updates** in the same menu is the way to get the newer home screen. If you can't update, ask your IT administrator to update the app.

**The import from Claude for Government Web failed.**
Run it again first. If it fails repeatedly, or if it finishes and something is missing, ask your administrator. Projects that other people shared with you are an expected gap, since the import does not bring them over.

**Contacts at a glance**

- Empty model picker or missing feature: your organization's owner.
- App you can't update yourself: your IT administrator.
- Repeated import failure or missing imported content: your administrator.